`block.TryPickText(out var textBlock)` is the check that Anthropic C# SDK code runs on each block of a Claude API reply to get at its text. The blocks come from `message.Content`, where `message` is the result of `client.Messages.Create`. When the check succeeds, `textBlock.Text` holds the text:

```csharp
foreach (var block in message.Content)
{
    if (block.TryPickText(out var textBlock))
    {
        Console.WriteLine(textBlock.Text);
    }
}
```